**Q: We've always filtered binder designs with Rosetta energies. How much would adding AlphaFold2 filtering actually gain us in the lab?**

Roughly an order of magnitude, according to the studies cited in the thresholds reference of Anthropic's binder-gauntlet skill. Bennett et al. (Nat Commun 2023) found that AlphaFold2 (AF2) filtering would retrospectively have raised success nearly 10-fold, and two prospective AF2-filtered libraries had 8- and 30-fold higher success than physics-filtered ones. Watson et al. (2023) attribute one of RFdiffusion's two orders of magnitude to AF2-type confidence filtering. Your Rosetta step still has value: Bennett found that Rosetta ddG "remains an effective filter", although it discriminated worse than AF2 pAE (predicted aligned error).